**Q: We access Claude through Amazon Bedrock. I assume that means the redesigned Claude projects aren't available to us?**

That's correct. According to Anthropic's November 30, 2026 announcement of the beta on Team and Enterprise plans, the redesigned Claude projects aren't available to some organizations, and access through a third-party provider such as Amazon Bedrock is one of the listed cases. The others that Anthropic names are the HIPAA-ready configuration, zero data retention (Claude Code included), customer-managed encryption keys, and some custom data retention settings. Anthropic introduces this list with "including," so it is not presented as exhaustive.